"Revoke an unused certificate" handles the lost certificate authority (CA) at the end of a Claude Enterprise MCP tunnel's switch to a CA that setup added. Start it when the tool call test passes on the new CA. You list the CAs that the tunnel's installs use, and an Owner compares that list with the unrevoked CAs under **Certificates**. The old CA is the one missing from the list, so the Owner revokes it. Any install still using it fails requests immediately.